**Walk me through resuming a paused turn when server-side fallback is configured. What stays fixed, and what if it's refused?**

With Resumable Messages on the Claude API (beta, header `resumption-2026-10-08`), keep `model` and `fallbacks` exactly as they were. The model that paused is the one that continues, which includes the fallback model if it had already taken over. The catch is that a resuming request doesn't fall back, even though `fallbacks` is still set. If Claude refuses that request, start the turn again. One exception exists: when the turn paused at `pause_turn`, you might be able to retry on another model instead. Check `stop_details.resumption`, and if its `type` is `available_on_other_model`, send the retry with its token within 5 minutes.